Facing a long list of gaps, a reconciliation specialist wants to see only the negative ones on a single platform and know how many remain. The dashboard from the tres-recon-gaps skill, part of the TRES Finance plugin for Claude Code, has filters for that in its toolbar.

There is a text search, a direction filter with the options All, Positive and Negative, and a platform filter whose list of platforms is auto-populated. He chooses Negative and picks the platform. Every filter updates the "X items" count pill in real time, so the total changes as he narrows the list. If a modal, a window laid over the page, is open, pressing ESC closes it, and so does clicking the overlay outside it.